A comic shop's PHP storefront uploads weekly pull lists for Claude with a seven-day limit. A code comment beside the upload reads "erased after a week," and a teammate wonders whether that is accurate.

```php
use Anthropic\Core\FileParam;

$list = $client->files->upload(
    file: FileParam::fromString($content, 'pull-list.txt', contentType: 'text/plain'),
    expiresInSeconds: 604800,
);
```

In the Claude Files API, used here through Anthropic PHP SDK 0.43.0 or later with no beta header, `expiresInSeconds` ends the file's usable life: after expiry, a message that references the file fails. That is different from erasure, because expiry is not a guaranteed-deletion control. A more accurate comment would say the list becomes unusable in messages after a week. Before depending on expiry for data handling, the team should read File expiration at `https://platform.claude.com/docs/en/build-with-claude/files.md`.